`web_tools.allowed_domains` and `git.allowed_hostnames` are both allowlists on a self-hosted Claude Managed Agents server, yet they treat subdomains in opposite ways. A domain in `web_tools.allowed_domains`, which limits what agents read through `web_search` and `web_fetch`, includes its subdomains. A hostname in `git.allowed_hostnames`, which limits where a session's repositories can be hosted, is compared exactly. It supports no wildcards, and it doesn't extend to subdomains.